An online shop triages incoming chats with Claude Haiku 5.5, passes tricky refunds to another Claude model, and sometimes returns to Haiku 5.5 to close out. The developer asks whether the reasoning survives in both directions. Preserved thinking, the feature that determines which earlier thinking blocks a model can use, treats the two directions differently.

Going up mostly works. Every model with preserved thinking reads Haiku 5.5's blocks, apart from Claude Fable 5.1 and Claude Mythos 5.1.

Coming back does not carry the other model's reasoning. Haiku 5.5 can't read blocks from the Claude Fable or Claude Mythos models, Claude Opus 5.6, Opus 5.5, Opus 5, Claude Sonnet 5.6, or Sonnet 5.5. The API drops those blocks for that request, doesn't bill them, and returns no error. Leave them in your history, because the model that wrote them reads them again after a switch back.